**Worked example: a support triage prompt in the Anthropic Console**

Suppose a developer wants an application to sort incoming support messages and uses the prompt tools that Anthropic described for the Anthropic Console on July 9, 2024.

She begins with the Console's built-in prompt generator, powered at the time of that announcement by Claude 3.5 Sonnet. Her input is a task description, "Triage inbound customer support requests," and Claude returns a prompt written for that task.

The prompt needs something to work on. She uses the test case generation feature, in which Claude generates input variables for the prompt. For this task the variable is an inbound customer support message. She runs the prompt with the generated message and reads Claude's response. Had she preferred to supply the message herself, she could have entered the test case manually.

After gathering more cases into a test suite, she decides to reword the prompt. She creates a new version and re-runs the suite. The Console can show the outputs of two or more prompts side by side, so she views the original and the revision together.

One question remains, which is whether the rewording helped. The Console lets subject matter experts grade response quality on a 5-point scale, so she asks a colleague who knows customer support to score the responses. The grades show her whether the change improved response quality.